**I skimmed the Code w/ Claude 2026 San Francisco schedule and figured "Building with Claude on Google Cloud" was a slide overview of cloud services, with nothing you could actually try. Was that the idea?**

No. The session, given by Ivan Nardini of Google Cloud on May 6, 2026, was billed as hands-on development done in front of the audience: "A live build from zero to deployed in thirty minutes." The project was a feedback app spanning five roles and the full software lifecycle. Its description also told attendees that they could test the finished app at the end of the session, so the plan ended with a deployed application for the audience to use.